A web designer works with Claude inside her editor and prefers typing to hunting through menus. She wanted quick ways to check her model, save a chat and start planning.

Claude Code 2.1.280 added six typed commands to the VS Code extension. `/status` opens a Status dialog with the session's version, account, model and server details. `/sandbox` opens a dialog for the sandbox mode, the unsandboxed fallback and excluded commands. `/chrome` opens the Claude in Chrome dialog. `/export` copies or saves the conversation as plain text. `/skills` opens the Slash commands dialog, which shows each skill's source, token estimate and on/off state, with a click to change the state. `/plan` switches to plan mode, sends a first planning prompt, or shows the session's plan. The Sandbox and Claude in Chrome dialogs also open from the panel menu.